A public function in the Anthropic SDK for Java that derives a JSON schema from a `Class` can fail review in three ways: it has no `JsonSchemaLocalValidation` parameter, it has one that is not the last parameter, or it has one that does not default to `JsonSchemaLocalValidation.YES`. Each is an Important finding. The requirement is one of the rules for hand-written code under "This repository's own rules" in the repository's REVIEW.md.